An organization that wants to keep certain labeled workbooks and attachments away from Claude inside Excel can do so by blocking their Microsoft Purview sensitivity labels. A workbook with a blocked label is one Claude will not work with, and an attached file with a blocked label is not uploaded. This behavior comes from sensitivity label blocking in Claude for Excel, Anthropic's Excel add-in, and the feature is available on Enterprise plans.